Correcting an AI model in one conversation does not teach it anything for the next. Its replies draw on whatever the context window (its fixed-size workspace) holds at that moment, and a correction is not something it learns from. A new conversation therefore begins from zero when no feature like memory or a project brings the earlier context along. Claude Academy's AI Capabilities and Limitations course has learners observe this behavior firsthand in a probe titled "The blank slate."